**Q: Fastest way to get the Agent SDK Workshop running?**

Clone the repository, install the dependencies, add your Anthropic API key, verify the setup and start the demo. The workshop uses the Claude Agent SDK for Python and needs Python 3.10 or later.

```bash
git clone <repo-url> agent-sdk-workshop
cd agent-sdk-workshop
pip install -r requirements.txt
cp .env.example .env
# edit .env and paste your key after ANTHROPIC_API_KEY=
./workshop check
./workshop demo
```

The `cp` line creates your own `.env` from the example, and you paste the key directly after `ANTHROPIC_API_KEY=` in that file. `./workshop check` confirms that everything works, and `./workshop demo` launches the first exercise. Windows users prefix the workshop command with `python`, as in `python workshop check`.